`GET /v1/organizations/service_accounts/{service_account_id}` reads one Workload Identity Federation service account from the Claude Admin API, and `POST` on that same path updates it. The `{service_account_id}` placeholder is the account's `svac_...` ID. A service account is the non-human identity that a federated token acts as. Both methods require the API version header and an OAuth access token with the `org:admin` scope, and neither accepts an Admin API key.